**What the Compliance API keeps about a message between Claude Code sessions**

When a message from a Claude Code cloud session is accepted into the same user's session that requires a trusted device, the Compliance API feed stores identifiers for it and leaves out its text. The origin is in `sender_session_id` and the destination in `target_session_id`, both in the form "cse_01HX...". A third value, `message_id` (such as "csev_01HX..."), refers to the message as the receiving session's transcript shows it. All three fields belong to the activity type `ccr_cross_session_message_accepted`.